**Q: One of our MCP servers has no login at all, since it's internal. Fine to put it behind a Claude Enterprise MCP tunnel as long as I restrict IPs?**

Leave it out until it requires OAuth. A tunnel should route only to MCP servers that require OAuth, plus their authorization server when sign-in needs it.

The IP restriction is a separate control against server-side request forgery, and it doesn't replace OAuth. In `config/mcp-proxy.yaml`, set `upstream.allowed_ips` to the narrowest ranges that still cover the servers you route to. If all of them sit in one /24, list only that range:

```yaml
upstream:
  allowed_ips:
    - 10.0.12.0/24
```

When you route to an authorization server, its address has to fall inside these ranges as well.